# Key problems by platform: Kubernetes and Docker Compose side by side

Rollbacks and restores of self-hosted Claude Managed Agents can fail over keys. This comparison sorts three symptoms by where they occur.

| Symptom | Kubernetes | Docker Compose |
|---|---|---|
| Log: `sealed under a different encryption key` | Edit the `cma-server-keys` Secret | Edit the old `.env` |
| Log: `no encryption key is configured` | Not covered here | Copy the key and reseal |
| `helm upgrade` fails with ready servers | Check environment keys | Not applicable |

**Row 1.** The old server needs the keys from the rotation and a fresh start. Put the newest key in `CMA_STORE__CREDENTIALS_ENCRYPTION_KEY`. For `CMA_STORE__CREDENTIALS_ENCRYPTION_KEYS_RETIRING`, a redeploy uses the new release's value if it has one, and a restore uses the key from the time of the backup.

**Row 2.** The old release lacks the key added during the upgrade. Copy the `CMA_STORE__CREDENTIALS_ENCRYPTION_KEY` line from the new `.env` to the old one, then run `docker compose down` in the old directory. A server with a key can't use unencrypted secrets, so encrypt them from the new directory before redeploying the old release:

```bash
docker compose up --build -d cma-server
docker compose exec cma-server /opt/cma-server/bin/linux_amd64/cma-server reseal -config /etc/cma-server/config.yaml
```

That path is for x86_64. On aarch64, use `linux_arm64`.

**Row 3.** After the servers start, a Job checks each environment's key against the database and fails on a key created after the backup. Rerun the server's `helm upgrade` and, while it waits, run `kubectl -n cma-server logs job/$server-environment-<environment-name>`. Here `$server` is the server's Deployment name, and the environment name comes from `environments` in the server values file. Run `kubectl -n <namespace> delete secret <name>` only for the message `Secret {namespace}/{name} records key {key}`. The next `helm upgrade` recreates the Secret with a new key. For other errors, keep the Secret and fix the error.